**`auth` on `beta:vaults:credentials create`: how to pass the body**

`auth` is a required field of the `ant` CLI's beta command `beta:vaults:credentials create`, and it holds a secret. A body like that should be piped from `printf` and not passed as a here-string (`<<<"$body"`), which can put the body in a temp file. The pipe is acceptable here because the field is required: should `ant` miss the piped body, it stops and sends nothing.

```sh
# "..." stands for the command's other flags
printf '%s' "$body" | ant beta:vaults:credentials create ...
```